Adding up how many bytes each stored file takes, or matching a file's name to its ID, can be done from a Claude Files API listing alone. With Anthropic's TypeScript SDK at 0.119.0 or newer and no beta header, each object produced by `client.files.list()` reports the byte count as `size_bytes`, the name as `filename`, and the file ID as `id`.

```typescript
let total = 0;
for await (const f of client.files.list()) {
  total += f.size_bytes;
  console.log(`${f.filename} -> ${f.id}`);
}
```